**Could someone show a complete Python example of starting an outcome in Claude Managed Agents? I'm new to the SDK.**

An outcome is a task that the agent revises against a graded rubric. With the Python SDK's beta sessions API, create the session, then send the event:

```python
session = client.beta.sessions.create(
    agent=AGENT_ID,
    environment_id=ENVIRONMENT_ID,
    async_tools={"type": "enabled"},
    title="Financial analysis on Costco",
)

client.beta.sessions.events.send(
    session_id=session.id,
    events=[
        {
            "type": "user.define_outcome",
            "description": "Build a DCF model for Costco in .xlsx",
            "rubric": {"type": "text", "content": RUBRIC_MD},
            "max_iterations": 5,
        }
    ],
)
```

`RUBRIC_MD` holds your Markdown criteria and is required, while `max_iterations` is optional (default 3, max 20). The agent begins once it receives the event, so send no kickoff `user.message`.